# Extended thinking with tools on Claude Sonnet 5.5

Extended thinking is the Claude API feature in which Claude reasons step by step before it answers and returns that reasoning in thinking blocks. Paired with tool use, it shows how Claude chooses between calling a tool and relying on what it already knows, how it moves through a task that takes several tool calls, and how it reads tool results and folds them into its reply. The two features together can raise token usage and lengthen response time.

## When the model thinks

Thinking on Claude Sonnet 5.5 is adaptive, requested with `thinking={"type": "adaptive"}` in the Python SDK. The model may reason before its first tool request, and it may reason again once a tool result comes back or between tool calls. That later reasoning is called interleaved thinking. It is possible on any turn and guaranteed on none, so an application has to be ready for thinking blocks in every assistant turn and must return all earlier blocks unchanged.

## How hard the model thinks

Depth is set by an effort level in `output_config`. Current models have no thinking token budget to set. The default is `"high"`. The levels `"low"` and `"medium"` give up depth in exchange for speed and lower cost, while `"xhigh"` and `"max"` are meant for the hardest problems.

## Whether the thinking is readable

The `display` field of the `thinking` parameter defaults to `"omitted"` on Claude Sonnet 5.5, and thinking blocks then arrive with empty text. A developer who wants to read the reasoning asks for a summary of it:

```python
thinking = {"type": "adaptive", "display": "summarized"}
output_config = {"effort": "high"}
```